**`tunnel`, `tunnel-gateway` and `tunnel-client`: what each name refers to**

These three names identify the published components of the MCP tunnel stack for Claude Enterprise:

- `tunnel` is the Helm chart.
- `tunnel-gateway` is the proxy image.
- `tunnel-client` is the tunnel client image.

Anthropic lists every release of the stack with a version and a `sha256` digest for each of the three, so a single release entry carries three versions and three digests.